**Why can't I use `\bSKU\b` in a schema pattern?**

*It's about the plainest regex I own.*

Word boundaries aren't available in the `pattern` keyword of Claude's structured outputs, and that covers both `\b` and `\B`. Three other regex features are also unsupported:

- backreferences to groups, such as `\1` and `\2`
- lookahead and lookbehind assertions, such as `(?=...)` and `(?!...)`
- complex `{n,m}` quantifiers with large ranges

Build the expression from supported parts instead, such as character classes, groups and `^...$` full matching. The restriction applies whether the schema shapes a JSON output or the input of a strict tool (`strict: true`). Claude 5.5 and earlier models differ in some rules and limits.